**How to combine memory, extended thinking and context editing in one Claude API call (Python)**

Context editing removes old material from a conversation automatically as it grows. The Claude Cookbook memory tutorial (Claude Sonnet 4.6, May 22, 2025) used it together with the memory tool and extended thinking, described these memory and context management features as beta, and marked the beta flag as required.

```python
response = client.beta.messages.create(
    betas=["context-management-2025-06-27"],
    model="claude-sonnet-4-6",
    messages=messages,
    tools=[{"type": "memory_20250818", "name": "memory"}],
    thinking={"type": "enabled", "budget_tokens": 10000},
    context_management={
        "edits": [
            {
                "type": "clear_thinking_20251015",
                "keep": {"type": "thinking_turns", "value": 1},
            },
            {
                "type": "clear_tool_uses_20250919",
                "trigger": {"type": "input_tokens", "value": 35000},
                "keep": {"type": "tool_uses", "value": 5},
            },
        ]
    },
    max_tokens=MAX_TOKENS,  # set by your application
)
```

1. Call the beta endpoint, `client.beta.messages.create`, and list `context-management-2025-06-27` in `betas`.
2. Register the memory tool, whose type is `memory_20250818`.
3. Turn on extended thinking. Thinking blocks accumulate over a session and consume tokens, and `clear_thinking_20251015` is the strategy that clears them. According to the tutorial, the strategy works only with `thinking={"type": "enabled", ...}` present in the call.
4. Put `clear_thinking_20251015` at the top of `edits`. When it is combined with `clear_tool_uses_20250919`, the strategy for old tool results, the thinking entry has to come first.
5. Decide how much thinking to retain. The setting above keeps the thinking of the last turn only. Writing `"keep": "all"` instead preserves every thinking block, which gives the most cache hits.

The thinking entry in this request has no `trigger`. That field is optional for `clear_thinking_20251015`, since the `keep` value determines what gets cleared.